"Sign in when needed" is a setting for Claude custom connectors that use the "OAuth" sign-in method. Turning it on lets tools that don't need an account work right away. To find it while adding a connector for a remote MCP (Model Context Protocol) server, open the three-dot menu under Other options and turn the setting on there.